**Approval request: a small paid test against Claude Fable 5.2**

Hi Marta,

I'd like your go-ahead for a billed run on the Claude API. Our agent uses Claude Fable 5.2, which has preserved thinking: the API checks that the history before each `thinking` block is unchanged, and an edit either drops the later reasoning or fails the request. Before I measure our conversations, I need to confirm that the check is active for us.

*Cost.* Each run of the self-test in the Python script `drop_block_probe.py` makes three short model calls, one that mints a thinking block and two that replay it. They are charged at the model's normal rates, so I won't start without your approval.

*Commands.* I plan two runs:

```text
python3 shared/preserved-thinking-migration/drop_block_probe.py --self-test --model claude-fable-5-2 --yes
python3 shared/preserved-thinking-migration/drop_block_probe.py --self-test --model claude-fable-5-2 --yes --mode error
```

In the first, the replay with edited history should report a `thinking_dropped` entry. In the second, that replay should get a 400.

*Betas.* The script attaches `thinking-binding-controls-2026-08-01` by itself on every request, so neither command names it. Our production requests carry no other beta. If they did, I would add it with `--beta <value>`.

*Credentials.* I'll use a test key in `ANTHROPIC_API_KEY`, which the script sends to `/v1/messages` as `x-api-key`. My shell also has `ANTHROPIC_AUTH_TOKEN` set. The script sends that variable as a bearer token, and when it finds both it sends only the token, so I'll unset it first to make sure the test key is the one used.

No production traffic is involved.

Thanks,
Ilya